**Reference note: two version-gated `ant` commands for Claude Managed Agents**

The `ant` CLI is the command-line surface of Claude Managed Agents (CMA). Two of its extras need a minimum CLI version. They are listed in `cma-primitives.md`, the CMA features and primitives inventory in Anthropic's `anthropics/launch-your-agent` repository, which underlies the design of the "launch your agent in ~60 min" skill. That inventory was compiled from a full read of the Managed Agents docs on 2026-06-14 and refreshed against the live docs and public release notes on 2026-09-21. By its own rule, the live public docs take precedence wherever it drifts.

**From `ant` 1.30.0: `ant apply`.** This command reads files in a repository and uses them to create and update agents, environments, skills, memory stores and deployments. The IDs of those resources are written to a lockfile called `claude-lock.json`, which the developer commits.

**From `ant` 1.32.0: `ant beta:sessions connect`.**

```bash
ant beta:sessions connect <session_id>
```

Running it attaches an interactive terminal to a session, which is one running agent instance. The user can follow the session live, send it messages, interrupt it, and allow or deny tool calls that are waiting. A real terminal is required, which is why scripts rely on `ant beta:sessions:events stream` and `send`.

Adding `--web` opens the Console session viewer from a local server in place of the terminal view. The Console is found at platform.claude.com under Managed Agents, where it lists sessions. Its viewer, restricted to Developer and Admin roles, has a timeline minimap and a transcript grouped by model request. An Inspector panel offers tabs for Session, Events, Tools, Resources and Threads, and includes cost and spend against a budget.